After two e-learning companies merge, an engineer is asked to inventory the acquired firm's reserved Claude capacity. The handover spreadsheet has just two columns, both for token rates, and she suspects that something is missing. She is right. The reserved capacity is a Priority Tier commitment on the Claude API, and it has four parts. Alongside input tokens per minute and output tokens per minute, it names a specific model version, such as Claude Opus 4.6, and a duration of 1, 3, 6 or 12 months. Both missing columns affect planning. The model version shows which of the course assistant's Messages API calls the commitment covers. The duration matters because service tiers are legacy and commitments are no longer available for purchase: holders can use Priority Tier through the contract end date, and anyone needing guaranteed capacity is directed to [contact sales](https://claude.com/contact-sales).